Which supported model ties a browser or desktop agent to the smallest set of platforms? For the beta browser and computer use SDK toolsets in Python and TypeScript, one model is absent from both AWS offerings and from Azure-hosted Microsoft Foundry. It appears through the Messages API only on Anthropic-hosted Microsoft Foundry, the two Claude Models on Google Cloud offerings and the Claude API. That model is Claude Mythos 5.2.